# Code review: a Claude Code hook for the Enterprise Admin Console

An administrator plans to add this to the organization-wide JSON that the Enterprise Admin Console delivers to Claude Code 2.1.336 or later. The first draft spelled the last key `onfailure`. This is the corrected version:

```json
{
  "hooks": {
    "PreToolUse": [
      {
        "matcher": "Write|Edit|NotebookEdit",
        "hooks": [
          {
            "type": "command",
            "command": "/opt/corp/bin/license-scan",
            "args": ["--stdin"],
            "onFailure": "block"
          }
        ]
      }
    ]
  }
}
```

**Intent: clear.** `license-scan` runs ahead of Claude's Write, Edit, and NotebookEdit tools, and a failure of the program blocks the change.

**Spelling: fixed, but test it.** The key is `onFailure`. Claude Code would have raised no warning about `onfailure`, and it stays equally silent about a typo in the matcher. After saving, attempt a change that this hook has to block, and confirm that it is blocked.

**Launch form: approved.** The hook has `args` and a full path, so Claude Code starts the program itself instead of going through a shell.

**Path: question.** Organization-wide hooks apply on macOS, Linux, and Windows alike. Is the program at `/opt/corp/bin/license-scan` on every system? If the location varies by operating system and the organization has a parent organization, move the hook into the policy of a group whose developers all use the matching system.

**Approvals: caution.** Check whether this or any later hook answers `allow`. That answer makes Claude Code run the call with no prompt to the developer, unless a deny or ask rule matches it. Should a hook ever approve a Bash command, that command runs outside the sandbox by default.